**Q: Three internal MCP servers, one Claude Enterprise tunnel. How does Claude tell them apart?**

By hostname. Every Claude Enterprise MCP tunnel has a tunnel domain, for example `abc123.tunnel.anthropic.com`. The tunnel stack in your network holds a route for each Model Context Protocol (MCP) server, and you choose each route's name. That name becomes a subdomain of the tunnel domain, and the route points to the server's internal HTTP or HTTPS URL.

Suppose that one route is named `docs` and its server's path is `/mcp`. The connector URL is then:

```
https://docs.abc123.tunnel.anthropic.com/mcp
```

Your other two servers get their own route names, and therefore their own subdomains and connector URLs.